**A dry run for a private or non-GitHub marketplace repository**

Consider a Claude Enterprise team whose plugin marketplace lives in a private repository, or on a Git host other than GitHub, and who wants to preview a synchronization. The Plugins API's repository check, `POST /v1/organizations/plugin_marketplaces/validate_repository`, only reads public GitHub repositories, so it does not fit this case. The team can zip the marketplace directory and upload it instead. Nothing gets connected and nothing is saved; the response just describes how a synchronization would turn out. The endpoint for this route is `POST /v1/organizations/plugin_marketplaces/validate_archive`.